The final click on Send stays with the user when Claude prepares a meeting invite. Asking for 30 minutes with the team before Thursday produces a drafted invite listing the attendees, which then waits. This is how Claude in Outlook, the Outlook add-in in Claude for Microsoft 365, responds to a scheduling request.